A freelance DevOps contractor upgrades a client's collector, which now takes traces on the standard path. She wants to drop the custom address and wonders whether the authentication header will survive.

The custom address is `traces.endpoint_url` on `anthropic_beta_telemetry_destination`, the OpenTelemetry destination resource in the Anthropic Terraform provider, which is in public beta. It holds the full URL for a collector that takes traces on a path other than `/v1/traces`. On create, `null` is the same as leaving it out. On update, `null` removes it:

```terraform
traces = {
  endpoint_url = null
}
```

The API then posts traces to the destination's top-level `endpoint_url` with `/v1/traces` appended. Her header is safe, because a change of this URL alone keeps the registered headers, the request headers sent with every delivery.